A reviewer asking what sensitive material an MCP tunnel Helm release (research preview on Claude Platform) leaves in the cluster can set aside the Workload Identity Federation settings. Helm may keep the `api.wif.*` values in release history, and that is not a risk, since they merely identify things. With programmatic access, the concern is the tunnel token and the TLS private keys at rest. Cover their namespace with the practices your organization normally uses for Kubernetes Secrets, because both are stored in the `mcp-tunnel` Secret.